**Jurisdiction assumption in the claude-for-legal worker-classification skill**

The jurisdiction assumption in the worker-classification skill of Anthropic's claude-for-legal repository limits the analysis to tests operative in the jurisdictions identified at intake. It explains that classification rules vary materially by state and country. It adds that the test governing one purpose, such as federal payroll tax, often differs from the test governing another, such as state wage/hour. Two changes can mean the analysis does not apply as written: work performed in a jurisdiction that was not analyzed, and a new purpose added later.